# Decision guide: which Code key in Claude Desktop on 3P restricts what

Several managed configuration keys for Code, the coding surface of Claude Desktop on 3P (third-party), have a narrower reach than their names suggest. Match the goal to the key, then read the limit.

**Goal: keep Code sessions off the laptop.** Use `disableDesktopLocalSessions` ("Disable local Code sessions", boolean, since 2.42304.0). It stops Code sessions on the device, including WSL, and leaves remote environments such as SSH. It does not move chats or tasks, which keep running on the device. It also has no hold on Claude Code started from a terminal.

**Goal: restrict network access.** `sshHostAllowlist` is the wrong tool. It turns on SSH sessions for listed hosts and does not limit network access.

**Goal: have the app's rules apply on an SSH host.** Look at the host itself. If it has its own Claude Code managed settings, they replace the app's rules unless they set `parentSettingsBehavior` to `"merge"`.

**Goal: confine the iOS Simulator to certain folders or hosts.** With `iosSimulatorEnabled` on (macOS 15 or later with Xcode), `allowedEgressHosts`, `allowedWorkspaceFolders` and `blockReadsOutsideWorkingDirectories` place no limit on the simulator tools. Builds run the scripts in the project, and the simulator has the Mac's network and can open home folder files.

**Goal: have a person approve simulator builds and launches.** These actions ask for permission, with exceptions. In Auto mode a safety check makes the decision, and Auto mode is the default unless `autoModeEnabled` is `false`. Bypass mode never asks. Taps and typing also go ahead without asking once they have been allowed.